Claude is helping customers of a tool-hire shop reserve equipment, and the Go developer needs the item and number of days out of each tool call. Looking at `resp.Content`, he finds that text and tool calls share one element type.

That type is `ContentBlockUnion`, a flattened struct in the Anthropic Go SDK. A type switch on `block.AsAny().(type)` yields the actual variant. For an `anthropic.ToolUseBlock`, `variant.JSON.Input.Raw()` returns the tool input as a raw JSON string, which `json.Unmarshal` can decode into his own struct:

```go
switch variant := block.AsAny().(type) {
case anthropic.TextBlock:
    fmt.Println(variant.Text)
case anthropic.ToolUseBlock:
    var in struct {
        Item string `json:"item"`
        Days int    `json:"days"`
    }
    if err := json.Unmarshal([]byte(variant.JSON.Input.Raw()), &in); err != nil {
        log.Fatal(err)
    }
}
```

`block.Input` is a `json.RawMessage`, not a parsed value.